**Q: Fresh machine, Python Claude Agent SDK, no custom paths configured. Where does it look for `claude`, and what happens if it comes up empty?**

With `cli_path` left unset in `ClaudeAgentOptions`, the Python Agent SDK searches your `PATH` and common install locations for the `claude` executable, which is the Claude Code CLI that it runs as a subprocess.

When the search finds nothing, connecting fails with a `CLINotFoundError`, and in this case the message comes with install instructions for your platform. If Claude Code simply isn't installed on the machine yet, installing it with the command for your platform resolves the error.